A junior developer on a restaurant-menu translation service has been asked to find out why some translations come back slowly. The person who administers the company's Claude account is away for two weeks, and she has no Admin permission. She can, however, change and deploy the service, which calls Claude through the Anthropic SDK.

OpenTelemetry SDK tracing fits her position. It is configured in code: she installs the Anthropic SDK and registers a tracer provider. No permission is required, so she need not wait for the administrator. Once it runs, her Messages API requests and their token usage are traced.

One limit applies. SDK tracing covers only clients that use the SDK. An older script in the same company that calls Claude without the Anthropic SDK would go untraced by this setup.